**`tags`: eligibility, format and failure mode**

`tags` is an object on remote sessions in the Claude Compliance API. Both the list endpoint and the messages (transcript) endpoint return it, in the format used for a chat's tags:

```json
"tags": {
  "cost_code": "CC-4410"
}
```

At eligible Claude Enterprise organizations, a user may tag a session if they own it and it sits outside any project. `session.tags` in the transcript response holds one session's current tags. Should the API fail to read tags for even one session, the entire request returns 503; retry with backoff.